# Practice set: predict the Security posture entry

For each case, predict the `status`, `rating` and `attestation` that the Compliance API's Security posture endpoint returns. An automatic control has a check that compares the current value with a recommended one, whereas a manual control depends on attestations, which are verdicts recorded by people. Every attestation below is in effect.

1. An automatic check fails, and the risk is accepted.
2. An automatic check gives `review`, and the control is attested Completed.
3. An automatic check gives `review`, and the control is attested Failed.
4. An automatic check gives `exceeds_baseline`, and the control is attested Completed.
5. An automatic check passes on the value whose risk was accepted.
6. An automatic check passes, and the control is attested Failed.
7. Three manual controls are attested `completed`, `accepted_risk` and `control_failed`.
8. A manual control has no attestation.

**Answers**

1. The entry has `failed_check_accepted_risk`, rated `passed`, with the attestation shown, and the Security posture page says Passed. No other kind of attestation is ever visible on an automatic control.
2. The status becomes `failed`, not `review`. The rating is `failed` and `attestation` is `null`, yet the page shows Passed.
3. The check's `review` status is kept, rated `failed`, with `null`. An unattested failing check likewise gives `failed` or `review`.
4. `exceeds_baseline` stays, rated `passed`, with `null`. The same holds for `passed` and `matches_profile`.
5. The check's own status and a `passed` rating remain, and `attestation` is `null`.
6. The verdict overrides the check, so both fields read `failed`, and the attestation is never shown.
7. The first two give `attested_completed` and `attested_accepted_risk`, both rated `passed` and shown. The third gives `failed` with `null`.
8. The status is `not_attested`, or `attestation_not_enabled` where nobody can attest. Both are rated `not_attested`.